An analyst complains to Henrik that the reporting agent asked which sections to include but let her pick only one. Henrik had rendered every question with radio buttons.

The Claude Agent SDK tells the application which questions accept several answers. When Claude calls the `AskUserQuestion` tool to ask clarifying questions, each entry in the input's `questions` array has a `multiSelect` field. If it is `true`, the user can select multiple options:

```json
{
  "question": "Which sections should I include?",
  "header": "Sections",
  "options": [
    { "label": "Introduction", "description": "Opening context" },
    { "label": "Conclusion", "description": "Final summary" }
  ],
  "multiSelect": true
}
```

The field belongs to each question, so one call can mix both kinds. Henrik reads `multiSelect` per question inside his `canUseTool` callback (`can_use_tool` in Python), showing checkboxes when it is `true` and keeping radio buttons when it is `false`.